**Confidence markers in Claude for Law School Clinics**

Claude for Law School Clinics, the `legal-clinic` plugin in Anthropic's claude-for-legal GitHub repository, flags confidence inline. Its skills place bracketed markers, such as `[UNCERTAIN: specific reason]`, directly in their output, so that students and supervising attorneys can see where the scaffold is uncertain and where it is asserting something. Each marker is a prompt to verify. The plugin's README puts the rule this way: "nothing marked is trusted."